In-app sign-in, where Claude Code signs a developer in to the organization's cloud provider as configured in the Enterprise Admin Console, takes over from the developer's own cloud credentials for model requests. On Google Cloud, credentials such as a `gcloud` login or a key file stop signing those requests. On Microsoft Foundry, the same goes for credentials such as an `az login`, or a Microsoft Foundry key or service principal in the developer's shell. Claude Code versions earlier than the one that has the in-app sign-in still sign model requests with these credentials.